**Q: Where in the created agent do I see if bash is on and whether it needs approval? There's no top-level bash entry in `tools`.**

Bash is nested inside the agent toolset. The `tools` array of a Managed Agents agent can hold three kinds of item: the agent toolset (`type: "agent_toolset_20260401"`), MCP toolsets and custom tools. Open the agent toolset's `configs` array, which has per-tool entries for tools such as `bash`, `edit`, `read` and `write`. Each entry has a `type`, a `name`, a boolean `enabled` and a `permission_policy`, which is an always allow, always ask or auto policy. For bash, find the entry with `name: "bash"` and read those last two fields.

This describes the response of the Claude API's `POST /v1/agents` endpoint, which is in beta and requires `managed-agents-2026-04-01` in the `anthropic-beta` header.